Before reporting a file download to the Claude API, an executor for the browser use tool (`browser_toolset_20260801`) can run a short validation. Confirm that no string exceeds 4,096 characters or includes control characters, Unicode line separators or paragraph separators; this covers `download_id`, `url`, `path` and `error`. Make sure `download_id` isn't empty and `size_bytes` is an integer of zero or more. Drop any field the event's `type` doesn't declare, such as `error` on `download_completed`. These are the constraints on download entries in a `browser_state` block's `state_changes`.